**Cowork runs code in a VM on the laptop. My understanding is that the EDR integration sees into that local VM but not cloud sessions. Is that accurate?**

Yes. When Cowork and unified Claude work locally, they execute shell commands and code in an isolated virtual machine on the user's computer. The Endpoint Detection and Response (EDR) integration lets admins run their organization's EDR sensor inside that machine, and the sensor sends activity to the console the security team already monitors. Coverage stops at the virtual machine on the user's computer, so Cowork sessions in the cloud are outside it. The integration was in beta as of November 5, 2026.